Every method under `client.beta.memory_stores.*` in the Anthropic SDK reaches the Memory Stores endpoints of Claude Managed Agents (beta) with `agent-memory-2026-07-22` already attached. The developer has no header to supply. Adding `managed-agents-2026-04-01` by hand to one of these calls puts two Managed Agents beta headers on the same request, a combination that memory store endpoints reject with a 400 error. The manual header should be left off.